**Mock interview: combining cache strategies on the Claude Messages API**

*Interviewer:* A support bot on Claude Opus 5.6 has a long, fixed system prompt and a chat that keeps growing. How do you cache it?

*Candidate:* I use both mechanisms of prompt caching. The system prompt gets an explicit breakpoint, which is a `cache_control` placed on the content block itself. The conversation is left to automatic caching, a top-level field that makes the system put a breakpoint on the last cacheable block.

```json
{
  "model": "claude-opus-5-6",
  "max_tokens": 1024,
  "cache_control": { "type": "ephemeral" },
  "system": [
    {
      "type": "text",
      "text": "You are a helpful assistant.",
      "cache_control": { "type": "ephemeral" }
    }
  ],
  "messages": [{ "role": "user", "content": "What are the key terms?" }]
}
```

*Interviewer:* Why mark a block by hand at all?

*Candidate:* Explicit breakpoints give more control. They suit prompts whose sections change at different frequencies, and here the instructions stay put while the chat changes every turn. They also help whenever I must decide precisely what is cached.

*Interviewer:* How many more explicit breakpoints fit in that request?

*Candidate:* Two. There are 4 slots, and the automatic breakpoint consumes one, which caps explicit ones at 3. The system block has already taken one of those. With 4 explicit breakpoints plus the top-level field, the API returns a 400 error.

*Interviewer:* A colleague also marks the final block of the request. Does it break?

*Candidate:* That depends on the TTL, the cache lifetime. If the marker's TTL equals the top-level one, automatic caching becomes a no-op and nothing fails. A different TTL on that last block produces a 400.